A bowling-league app's backend builds its HTTP requests by hand. At season's end the developer has two chores: freeze the agent's collection of league notes, and wipe a scoreboard API key from one old snapshot. He is unsure which verb and path each needs.

For Claude Managed Agents memory stores, both are `POST` requests to action suffixes:

```
POST   /v1/memory_stores/{memory_store_id}/archive
POST   /v1/memory_stores/{memory_store_id}/memory_versions/{version_id}/redact
```

Archiving cannot be undone. An archived store can't be attached to new sessions and rejects new memory writes, though past versions can still be redacted. Redacting scrubs the content from one memory version, the immutable snapshot of a change, while keeping actor and timestamps. For a leaked key, delete the memory as well, and use vault `environment_variable` credentials in future.

Memory stores are in public beta under the `agent-memory-2026-07-22` header; also sending `managed-agents-2026-04-01` on these requests returns a 400.